Every morning Owen, a support lead at a small software company, scrolls through a Slack channel of customer requests and retypes the real bugs into Linear by hand. He wants that sorting to happen without him.

A Claude Code cloud scheduled task suits this job. It is a saved prompt, one or more repositories and a set of connectors that runs automatically in the cloud. The feature is in research preview on Pro, Max, Ultra, Team and Enterprise plans. Connectors are the claude.ai integrations on Owen's account, and a task can use these connected MCP connectors to read from and write to external services during each run.

With Slack and Linear connected, Owen creates a task at claude.ai/code/routines or with `/schedule` in the CLI. His prompt tells Claude to read the support channel, triage the requests and create issues in Linear.